Three valuation methods give three sets of low, base and high per-share values, and a single price target has to come out of them. The approach is to multiply the base value of each method (discounted cash flow, NTM trading comps and precedent transactions) by its weight, add the results, and round the weighted average. Dividing that target by the current price and subtracting 1 gives the upside, as in the illustrative `$59.00 / $42.00 - 1`. This is the valuation summary table of Step 5 in Task 3 of Anthropic's initiating-coverage skill (anthropics/financial-services).